**Could we just make `drop_block` our permanent global default and stop thinking about history edits?**

As a blanket way to hide a change your code keeps making, no. On the Claude API, `prefix_mismatch_behavior: "drop_block"` discards a replayed `thinking` block that fails the preserved-thinking check (the history before it changed) so the request succeeds, but it does nothing about the edit.

Three uses are sound. You can use it to measure how often blocks are dropped, as a recorded stopgap while you fix a known change, or for a planned drop, such as after your own code replaces older turns with a summary. If your code rewrites an earlier message on each request, for instance, none of those applies, and the rewrite is what needs fixing.